Request counts have jumped at a payroll software company. Its agent reconciles timesheets for hundreds of staff, and the code forwards each mismatch to Claude the moment it appears.

The reconciliation is an async tool call on the Claude Messages API, so the application may send progress updates: later `tool_result` blocks for the same call with `status: "running"`. Each update costs a request and a response from Claude. The fix is to collect the output that arrives between requests and send it as one block, with a line break between outputs:

```json
{
  "type": "tool_result",
  "tool_use_id": "toolu_01",
  "content": "Job 19: still running.\nMismatch in row 14\nMismatch in row 52\nMismatch in row 87",
  "status": "running"
}
```

A message carries one result for each call, and output that becomes ready while a request is in flight goes in the message after that request's response.